**Allowlist plus `disable_ip_validation` together?**

*I want to keep my list of approved ranges in the MCP tunnel proxy config but temporarily switch checking off while debugging. Just flip the flag?*

You have to pick one. `upstream.allowed_ips` and `upstream.disable_ip_validation` are mutually exclusive, so take the list out if you turn validation off.

`upstream.allowed_ips` names the IPv4 CIDR ranges or single addresses that the proxy is allowed to connect to. Unset, it defaults to the RFC1918 private ranges. `upstream.disable_ip_validation` defaults to `false`, and enabling it removes upstream IP validation entirely rather than loosening it. If one MCP server sits outside your permitted ranges, adding its address to `allowed_ips` keeps validation on. MCP tunnels on Claude Platform are in research preview.